To have Claude reason about a tool result before its next call on Microsoft Foundry (hosted on Anthropic) or Claude Models on Google Cloud (Google managed), seventeen models work through the Messages API without a beta: Claude Haiku 5.5, Claude Sonnet 4.6, Claude Sonnet 5, Claude Sonnet 5.5, Claude Sonnet 5.6, Claude Opus 4.6, Claude Opus 4.7, Claude Opus 4.8, Claude Opus 5, Claude Opus 5.5, Claude Opus 5.6, Claude Mythos 5, Claude Mythos 5.1, Claude Mythos 5.2, Claude Fable 5, Claude Fable 5.1 and Claude Fable 5.2. This capability is called interleaved thinking.